# Code review: a hook that posts to its own Claude Code session

A Claude Code session with cross-session messaging enabled has an inbox socket, and a hook can post to it. In this Python hook, `open_inbox`, `send_line`, `post_message` and `run_tests` are the author's own helpers.

```python
conn = open_inbox(HARDCODED_PATH)
output = run_tests()   # takes several minutes
post_message(conn, output)
```

**Comment 1: read the path from the environment.** Claude Code exports it to hooks and Bash commands as `CLAUDE_CODE_MESSAGING_SOCKET`, before any hook runs (even `SessionStart`) when the session starts with messaging on. For a manual check, `/status` lists it in the `Peer address` row, prefixed with `uds:`.

**Comment 2: connect last.** A connection that hasn't sent a complete line within 30 seconds is closed, so this one dies during the tests.

**Comment 3: authenticate.** The first line can be `{"type":"auth","token":"<token>"}`, using the value of `CLAUDE_CODE_MESSAGING_TOKEN`. It is optional on macOS, Linux and WSL 2. Native Windows requires it, and closes a connection lacking a valid auth line first without delivering anything.

```python
import json, os

output = run_tests()
conn = open_inbox(os.environ["CLAUDE_CODE_MESSAGING_SOCKET"])
send_line(conn, json.dumps({"type": "auth",
    "token": os.environ["CLAUDE_CODE_MESSAGING_TOKEN"]}))
post_message(conn, output)
```

**Comment 4: delivery isn't guaranteed.** Socket messages pass the same inbound controls as other peer messages. When no `crossSessionInbound` value applies, Claude Code delivers a message it verifies came from the session's own child process. If neither process evidence nor the token verifies the sender, the message asserts no permission class, and a session that bypasses permission prompts holds it for approval.